# When Claude Code sends the `customHeadersHelper` header

`customHeadersHelper`, a settings key available in Claude Code v2.1.341 or later, names a script that prints an extra header for a proxy in front of a Claude apps gateway. Once it is set up, Claude Code attaches the header in four situations: signing in, renewing the sign-in, fetching settings, and calling a model. The header is not limited to the gateway. When a developer selects a cloud provider such as Amazon Bedrock, that provider gets the header as well.